Half a city name with an unclosed brace, `"{\"location\": \"San Fra"`, is what a weather tool's arguments can look like in the middle of a Claude Messages API stream. The API sends tool input as partial JSON strings for the sake of maximum granularity, even though the finished `tool_use.input` is an object every time. Joining the pieces and parsing the result after the block's `content_block_stop` event yields that object. Each piece is found in the `partial_json` field of a delta whose type is `input_json_delta`.